Conventional Commits is the commit message format used in `anthropic-sdk-csharp`, the repository of Anthropic's official C# SDK. According to its `CLAUDE.md` guide, these commits drive release-please and the changelog. The guide gives an open-ended list of types:

```
feat(scope):
fix(scope):
chore
docs
refactor
```

The `feat` and `fix` forms are shown with a scope in parentheses.